**Pointer location as a tuple? And how does a repeated key press reach my Python desktop driver for Claude?**

Return a result object for the pointer. In the beta computer toolset of the Claude Python SDK, `cursor_position` returns `BetaComputerCursorPositionResult(x=x, y=y)`. `key` presses `input.text` with the count `input.repeat or 1`, and `type` types `input.text`. Both of those return `None`.

```python
def cursor_position(
    self, context: BetaToolsetCallContext, input: BetaComputerCursorPositionInput
) -> BetaComputerCursorPositionResult:
    x, y = self.display.cursor()
    return BetaComputerCursorPositionResult(x=x, y=y)

def type(
    self, context: BetaToolsetCallContext, input: BetaComputerTypeInput
) -> None:
    self.display.type(input.text)

def key(self, context: BetaToolsetCallContext, input: BetaComputerKeyInput) -> None:
    self.display.press(input.text, input.repeat or 1)
```

`self.display` is your desktop wrapper. Implementing `type` or `key` requires a `confirm` callable unless `configs` turns them off.